`curl: (56) Failure writing output to destination` and the related `curl: (23) Failure writing output to destination` mean that Bash did not receive the complete Claude Code install script. They come from the piped install command, which downloads the script and hands it to Bash for execution:

```bash
curl -fsSL https://claude.ai/install.sh | bash
```

The two exit codes point to different moments of failure. Code 56 indicates that the download itself was interrupted. Code 23 indicates that curl could not write the data it received to the pipe, usually because Bash exited early.